The union type `*anthropic.BetaClaudeTagBundleTargetUnion` is the result of adding a target to a Claude Tag bundle with the Anthropic Go SDK. Behind it is a POST request to `/v1/organizations/claude_tag/bundles/{bundle_id}/targets`, built from the bundle's ID and an `anthropic.BetaOrganizationClaudeTagBundleTargetNewParams` struct. The method to call, which is part of the beta API, is `client.Beta.Organization.ClaudeTag.Bundles.Targets.New`.

```go
// params has type anthropic.BetaOrganizationClaudeTagBundleTargetNewParams
target, err := client.Beta.Organization.ClaudeTag.Bundles.Targets.New(ctx, bundleID, params)
```